Rosa leads a support team at a scheduling-software company. Twice in one month, two different agents spent an afternoon digging up the same answer about calendar sync, because nobody wrote it down the first time.

The `/customer-research` skill in Anthropic's customer-support plugin, part of the knowledge-work-plugins repository, addresses this in the last step of its workflow, called Knowledge Capture. Once research is complete, the skill tells Claude to suggest keeping what was found, with offers such as:

- "Should I save these findings to your knowledge base for future reference?"
- "Want me to create a FAQ entry based on this research?"
- "This might be worth documenting — should I draft a runbook entry?"

These are offers, so Rosa's agents choose whether to accept. The stated purpose is to build institutional knowledge and reduce duplicate research effort across the team.